`chat_cowork_unified_metrics.sessions`, of type `AnalyticsChatCoworkUnifiedSessionsMetrics`, holds Cowork session activity recorded while members had Chat and Cowork unified turned on. That feature places Cowork's features inside claude.ai chat. Every field in the object is the same measure as the field of the same name in `cowork_metrics`. It is returned by List User Activity (`GET /v1/organizations/analytics/users`) for Claude Enterprise organizations with a `read:analytics` API key, and its parent object is omitted where Chat and Cowork unified is not available.